Workflow Builder for GoHighLevel, a plugin in the Claude marketplace, includes eight skills: audit-automation, change-automation, check-automation-results, design-automation, explain-automations, more-gohighlevel-tools, publish-automation and trace-contact. Seven of them deal with GoHighLevel workflows, from checking and editing to publishing and tracing a single contact. The remaining one, more-gohighlevel-tools, reads or changes the parts of GoHighLevel that are not workflows.